To check an MCP OAuth credential kept in a vault on Claude Models on Google Cloud (Anthropic managed), a caller sends `POST /v1/vaults/{vault_id}/credentials/{credential_id}/mcp_oauth_validate`. This check has a dedicated IAM permission, distinct from `vaults.get` for reading credentials and `vaults.update` for changing them. Its name is `vaults.verify`, and the Claude User and Claude Admin roles (`roles/claude.user`, `roles/claude.admin`) include it.